**Q: Can I change models from my phone during a Remote Control session, and will that mess with my default in Claude Code?**

You can, provided you have Claude Code v2.1.238 or later. When you pick a model from a device connected through Remote Control (claude.ai/code or the Claude app linked to a session on your machine), Claude Code runs the session on that model.

Whether your default changes depends on how you pick. A choice made in the device's model control applies to the current session only. Sending `/model <name>` from the device to an interactive session goes further: Claude Code also makes that model your default for new sessions. For a one-time switch, use the model control.